`.claude/skills/steward/SKILL.md`, the repository's rules file for PR Steward, applies wherever it disagrees with your own PR Steward settings once PR Steward has started on a GitHub pull request. Your comments on that pull request override your own settings there. A comment that asks PR Steward, Claude's pull request agent, to stop or hold off goes further and also overrides the repository file.